**First message works, but continuing the thread fails once a refusal triggers fallback. Why?**

*The error is `thread_fingerprint_mismatch`.*

A message thread on the Claude API keeps one model. When the SDK's client-side refusal fallback middleware (beta) retries a refused request, it changes `model` to the fallback entry's model but keeps `thread` as you sent it. For a continue request, that asks the thread to carry on with a different model, and the retry fails with `thread_fingerprint_mismatch`.

The fix is to send requests without `thread` when you use the middleware. Check the tool runner too: it uses a thread by default, so the same error can appear even if your code never sets `thread`. Turn off the thread in the tool runner.